**A `409` after resending an add-credential request in Claude Tag**

Resending a request to add a credential to a Claude Tag Bundle can return status `409` because a credential with identical `allowed_hosts` and `path_prefixes` is already there. Usually the first attempt created it, so you can stop. If the request wasn't a resend, use the ID in `error.details.credential_id` to read the matching credential before any change, since the secret in it may belong to another person and can't be restored. The beta Claude Tag API, open to Claude Enterprise organizations only, calls this conflict `credential_already_exists`.